**"Invalid action template: missing config or handler"**

The console warning "Invalid action template <filename>: missing config or handler" in the email-agent demo (anthropics/claude-agent-sdk-demos, Actions Specification v2) means a TypeScript file in the actions directory was skipped. Either it exports no `config` with an `id`, or its `handler` export is not a function. A file that fails during import produces a logged error instead, and neither problem prevents other templates from loading. Valid templates are keyed by `config.id`, not by file name. These checks live in the private `loadTemplate()` method of `ActionsManager`.